**Q: Writing a Java client for `claude-sonnet-5-6` on Claude Models on Google Cloud (Google managed), caching enabled. I read that resumed requests may use a different output limit. Can mine?**

Not in your setup. In general, `max_tokens` is one of the few fields a resuming request in Resumable Messages (beta, header `resumption-2026-10-08`) may change. On the Google-managed platform with prompt caching, however, users of the Python, Go, Java, or PHP SDK should hold it at one value for the whole turn. That replaces the usual rule there of ordering `messages` ahead of `resumption` and other changing fields.

In Java, pass the same number to `.maxTokens()` on the first request and every resume. The equivalents are `max_tokens` in Python, `MaxTokens` in Go, and `maxTokens` in PHP.